On the Get Plugin endpoint of the Claude Plugins API (`GET /v1/organizations/plugins/{plugin_id}`), `organization_id` can point at a different organization only for a `read:org_audit` or `read:compliance_org_data` key created for all of a parent's linked organizations. Any other key may pass nothing but its own organization's ID in this query parameter, and naming another organization returns a 404. The Plugins API is offered to Claude Enterprise organizations without HIPAA readiness enabled.